**The daily-brief deployment has `amount: "500"` in its budget. Does that really allow $500 per run? Seems like a lot for a morning summary.**

No, the cap is $5.00 per run. A Claude Managed Agents budget amount is written in cents, and it is a string, which is why `"500"` appears in quotes. The daily-brief quickstart in anthropics/claude-quickstarts sets its spending cap in the frontmatter of `agents/daily-brief/deployment.md`:

```yaml
budget:
  type: limit
  max_list_cost:
    amount: "500" # a string, in cents: "500" is $5.00 per run
    currency: USD
```

The budget has `type: limit`, and `max_list_cost` carries two fields, the `amount` and the `currency`, which is `USD` here.